Observing deletions first and forbidding them outright are separate goals, and a self-hosted Claude Managed Agents worker (beta) has a setting for each. For a preview, you want the worker to run enabled mode's checks and just record which memories it would have removed from the memory store: that is `"log_only"`. For a guarantee that the worker removes nothing from the store, choose `"disabled"`. Both values go in the `memory_sync_deletions` option of `EnvironmentWorker`, as in this Python constructor call:

```python
worker = EnvironmentWorker(
    client,
    environment_id=environment_id,
    environment_key=environment_key,
    workdir="/workspace",
    memory_sync_deletions="disabled",
)
```